A risk analyst knows the committee will ask how much room the borrower has if sales soften. Her usual method is copying the model tab and overwriting inputs one by one.

Claude for Excel can build these views in the open spread. For sensitivity, she can ask for a covenant cushion view, meaning the headroom against each covenant, "at +/- 5% revenue and +/- 100bp on the lease assumption". For a stress case, she can type:

```
build me a downside scenario in a new tab — revenue down 10%, gross margin down 200bp, hold opex flat. show me where covenants break
```

The scenario goes in its own tab and shows which covenants fail. Order matters: the downside case comes after she has signed off on the base case.